A sales manager is going on holiday and wants to pause the script that alerts him about messages from key accounts. So far his developer has done this by moving the script's file out of its folder and back again.

For the email-agent demo, a TypeScript project in the Claude Agent SDK demos repository (anthropics/claude-agent-sdk-demos), such scripts are called listeners, and the design defines a message for switching one on or off. The client sends it to the server over WebSocket:

```typescript
// Client → Server
{
  type: "listener_toggle",
  listenerId: string,
  enabled: boolean
}
```

The `listenerId` is the unique `id` from the listener's configuration, and `enabled` is the desired state. To request a pause for a listener with the id `key_accounts`, the browser would send:

```typescript
ws.send(JSON.stringify({
  type: "listener_toggle",
  listenerId: "key_accounts",
  enabled: false
}));
```